`except.tools`, nested under `web_fetch.url_sources.server_tool_results` in the Anthropic Terraform provider's `anthropic_beta_agent` resource, is the list of tools whose results do not contribute URLs that a Managed Agents agent may fetch. The list holds between 1 and 128 entries, and every entry carries a different name. An empty list is rejected. When no tool's results should be left out, the `all` option is used in place of `except`.

```terraform
# inside tools.agent_toolset_20260401.configs.web_fetch.url_sources
server_tool_results = {
  except = { tools = [{ name = "web_fetch" }] }
}
```